Halfway through swapping out an expiring signing authority, a developer at a bike-share operator wants proof that the new files match before bouncing any pods. Her Claude Enterprise MCP tunnel was installed with Helm, and setup created its certificate authority (CA). After setup has run again, she checks that the stored CA signed the stored server certificate:

```bash
kubectl -n mcp-tunnel get secret mcp-tunnel -o jsonpath='{.data.ca\.crt}' | base64 -d > ca.crt
kubectl -n mcp-tunnel get secret mcp-tunnel -o jsonpath='{.data.tls\.crt}' | base64 -d |
  openssl verify -no-CApath -no-CAstore -CAfile ca.crt &&
  kubectl -n mcp-tunnel rollout restart deployment/mcp-tunnel &&
  kubectl -n mcp-tunnel rollout status deployment/mcp-tunnel
```

Any `ca.crt` already in her working directory is overwritten by the first line. The `&&` chain restarts the deployment only when verification succeeds. She continues if the check prints `OK`; with any other result, she revokes nothing. An install not named `mcp-tunnel` needs its own name substituted.